# Worked example: a turn that accepts terms halfway through

An application uses Claude's browser use tool (`browser_toolset_20260801` on the Messages API) to reserve a meeting room. The booking site demands a login, so the team signs in with a dedicated low-privilege account. Without that requirement, the browser would use a fresh profile with no credentials. Either way, Claude stays isolated from sensitive data and actions, which narrows what injected page text can reach, and account-changing actions still need a human's confirmation.

Suppose one turn carries three calls:

| Order | Member | Purpose |
| --- | --- | --- |
| 1 | `switch_tab` | Move to the booking tab |
| 2 | `left_click` on `ref_7` | Open the room details |
| 3 | `left_click` on `ref_9` | Press "Accept terms and book" |

The executor, the application code that runs these calls in order, applies its confirmation check before each one. A single turn can hold several calls, and here only the third is consequential. Accepting terms requires affirmative consent, as do purchasing, modifying accounts, and messaging, so the executor pauses for a person at call 3.

After approval, the results look like this:

1. `switch_tab` returns exactly one `browser_state` block, as `new_tab`, `list_tabs`, and `close_tab` would. No image may accompany it.
2. The first click returns a `text` block: `Clicked element ref_7.`
3. The second click returns `Clicked element ref_9.` plus an `image` block showing the page after the action.

That last image is optional. Only `screenshot` and `zoom` must return one, but any result outside tab management may add it, and Claude then sees the outcome without issuing a `screenshot` call. A member's `tool_result` can't contain anything other than `text`, `image`, and `browser_state` blocks.